**Preventing path traversal when an MCP client shares directories**

Path traversal is guarded against by having the client validate all the URIs it hands to a server, and in the Model Context Protocol (MCP) this check is mandatory. Three other mandatory client duties accompany it: sharing only locations with appropriate permissions, putting proper access controls in place, and monitoring the accessibility of what was shared. Together they form the MUST-level security considerations for clients that use Roots, the filesystem-exposure feature deprecated in protocol version `2026-07-28`.